**HTTP client threads stalling under slow callbacks in Java**

Slow callbacks on async Claude API calls can end up blocking the HTTP client's threads, or the thread that issued a call. This happens in the Anthropic Java SDK when every thread available for starting async requests and running chained callbacks is busy, because further work then executes on the thread that submits it. The pool in question is the client's default completion executor, and it holds at most 64 threads, so 64 callbacks blocking at once are enough to fill it.